**Showing the math behind an eval's price**

A bare dollar total for a Claude eval hides what was assumed. A useful estimate lays out each step. It states the pilot run's median input and output tokens and their range, the model's prices in dollars per million tokens ($/MTok), and the cost per case C that follows. It then gives the total with low and high bounds, plus the minutes expected. The line that produces the total is the full-run formula, N cases × R reps × C, where reps are repeated runs of each case.